A `tools/call` request in Model Context Protocol (MCP) version 2026-07-28 invokes a tool on the server. The complete example below calls `get_weather` with the argument `location` set to `"New York"`. Its `params._meta` object carries the protocol version, the client's name and version, and an empty client capabilities object.

```json
{
  "jsonrpc": "2.0",
  "id": "call-tool-example",
  "method": "tools/call",
  "params": {
    "_meta": {
      "io.modelcontextprotocol/protocolVersion": "2026-07-28",
      "io.modelcontextprotocol/clientInfo": {
        "name": "ExampleClient",
        "version": "1.0.0"
      },
      "io.modelcontextprotocol/clientCapabilities": {}
    },
    "name": "get_weather",
    "arguments": {
      "location": "New York"
    }
  }
}
```